An IT administrator at a game studio, Marek, has been posting reminders in team chat asking developers not to run Claude Code in the mode where it executes everything without asking. The reminders get forgotten, and he wants the rule enforced on the machines themselves.

That mode is `bypassPermissions`, and the Claude Code setting `permissions.disableBypassPermissionsMode` turns it off. The key is unset by default. It is not a Boolean: its only value is the string `"disable"`.

```json
{
  "permissions": {
    "disableBypassPermissionsMode": "disable"
  }
}
```

The key can go in any settings file: user (`~/.claude/settings.json`), project (`.claude/settings.json`), local (`.claude/settings.local.json`), or managed. It is typically set in managed settings, the ones an organization deploys, to enforce organizational policy, which is where Marek puts it.